**Fixing `the hook did not finish` in Code Mode**

`the hook did not finish` means that a `PreToolUse` hook gave no decision on a tool call in Claude Code's experimental Code Mode, where Claude writes JavaScript that makes the calls. One fix is to raise the hook's `timeout`. Another, available on a `command` or `http` hook, is to add this setting:

```json
"onFailure": "continue"
```

An agent hook may still produce the error. In that case, move its check into a `command` hook.